The claude-tag-oncall README lists eight kinds of connected tools that this oncall plugin for @Claude in Slack works best with, roughly in priority order:

1. Code host
2. Metrics / monitoring
3. Error tracking
4. Paging / incidents
5. Tickets
6. Runbooks / docs
7. Feature flags
8. Status page

The ordering is described as approximate, and none of the eight is required in order to start using the plugin.